Noor's prototype for a car rental company generates fleet spreadsheets with Claude and is about to go live. She liked getting improvements for free during development, but she does not want the production output to shift without her knowing.

Versioning of Claude Skills (beta packages of instructions, code and resources) covers both needs. The Claude Cookbook Skills tutorial of October 14, 2025 recommends `"latest"` for Anthropic-managed Skills such as `xlsx`, because Anthropic updates them automatically, and advises pinning a specific version for production stability. Custom, user-defined Skills take epoch timestamps as versions.

In the Anthropic Python SDK, the version sits in the `container` passed to `client.beta.messages.create()`:

```python
container={"skills": [{"type": "anthropic", "skill_id": "xlsx", "version": "latest"}]}
```

For launch, Noor can read `latest_version` from `client.beta.skills.list(source="anthropic")`, on a client sending the `anthropic-beta: skills-2025-10-02` header, and hard-code that value in place of `"latest"`.